**An agent that runs cleanly may still be losing telemetry**

A successful Claude Agent SDK run does not prove that OpenTelemetry data was delivered. The reliable check happens on the receiving side: after the task finishes, look in your collector's logs for arriving spans, metrics, and log events. The check is needed because of the default behavior of the Claude Code CLI, which throws telemetry away without surfacing an error to the application when the OTLP endpoint cannot be reached or refuses the data.